**Choosing the inference profile prefix for Claude Code on Amazon Bedrock**

On Amazon Bedrock, Claude Code derives a cross-region inference profile prefix from the AWS region. From Claude Code v2.1.224 onward, you can name a different prefix to be attempted first: `global`, `us`, `eu`, `apac`, `jp`, or `au`. The choice has no effect in AWS GovCloud regions. The environment variable that carries the prefix is `ANTHROPIC_BEDROCK_REGION_PREFIX`, shown here in a `settings.json` file:

```json
{
  "env": {
    "ANTHROPIC_BEDROCK_REGION_PREFIX": "eu"
  }
}
```